Switching to `unrestricted` networking is the wrong fix for the errors that the Claude API returns to restricted calls from a `limited` cloud sandbox in Claude Managed Agents (beta). Under `unrestricted` networking, anything in the sandbox can leave it. The advice holds even when the error text closes by suggesting a sandbox with full or unrestricted network access. Leave the networking setting alone and relocate the failing Claude API calls so that they run outside the sandbox.